When a Claude Code plugin changes over time, its existing users should find notes on anything that breaks, and they should see an old component clearly marked as deprecated before it disappears. Each release should carry an updated version in the `plugin.json` manifest, and every component should be checked to confirm it works once the changes are made. That guidance on versioning, deprecation, breaking changes and testing comes from the maintenance practices of plugin-structure, a skill in the plugin-dev plugin of Anthropic's claude-plugins-official repository.